**A couple of our Google Cloud projects have data sharing switched on for a Claude model. Is that worth mentioning when we ask about EFS, or can it wait?**

Raise it first. When you set up Enterprise Frontier Safeguards (EFS), the beta feature on Google Cloud's Agent Platform, tell Anthropic first if data retention or data sharing is on for any Claude model in your projects. Either setting, on any Claude model, is enough to require the heads-up. The people to tell are your Anthropic account team, who also give you access to EFS and the setup guide. A customer with no account team contacts the Anthropic sales team at https://claude.com/contact-sales and tells them the same thing.